**Three edits for a new Managed Agents resource**

An extra `archive` line in `agents/teardown.sh`, an extra getter in `src/lib/resources.ts`, and an extra definition file together make up a new resource. The definition file goes in `agents/`, `environments/`, `vaults/` or `memory_stores/`, and its directory must appear on the `ant apply` line; `memory_stores` is absent from the existing command, `ant apply --yes agents environments vaults`. This procedure comes from the `CLAUDE.md` of the road trip planner, a quickstart in anthropics/claude-quickstarts.